A newsroom tool has a lead agent delegate fact-checking to another agent. Editors see the lead agent's words appear live, but the fact-checker's text never shows up as it is written, and the developer suspects a bug.

This is how event deltas, the live text previews in Claude Managed Agents (beta), are scoped. A stream connection previews only the thread it reads. The session-level stream, `GET /v1/sessions/{session_id}/events/stream`, covers the primary thread, and previews from a child thread are never cross-posted there.

To follow the fact-checking subagent, the tool opens that subagent's thread stream at `GET /v1/sessions/{session_id}/threads/{thread_id}/stream` and opts in on that connection with `event_deltas[]=agent.message`. The thread ID comes from listing the session's threads with `GET /v1/sessions/{session_id}/threads`. Showing both agents live therefore takes two connections, one for the primary thread and one for the child.